**Why does one model show a weird epoch release date, and why is `deprecated_at` null on most of them?**

Both are expected in the Claude Models API. The `created_at` field is an RFC 3339 datetime string for when the model was released, but if the release date is unknown it may hold an epoch value, so don't treat an epoch timestamp as a real launch date. The `deprecated_at` field, also RFC 3339, records the model's most recent deprecation. It stays `null` while the model's `lifecycle` is `active`, and it is filled in for models that are `deprecated` or `retired`.